**Q: Any hard number on time saved by Slack's Claude features?**

The figure is 97 minutes per week. Anthropic's customer case study on Slack, a Salesforce company, reports that the average Slack user saved that much time through the summarization and recap features powered by Claude models. The number is an average across users, and it is attributed specifically to those two kinds of feature: summaries of channels and threads, and recaps that give an overview of priority discussions across channels. Anthropic lists it first among the results Slack achieved through the collaboration.